**A read-only security check for your agent**

You can find out which security settings on an agent differ from Anthropic's recommendations without modifying anything. For the Claude Managed Agents beta, Claude Code can compare the agent, plus its vaults and environments, with the secure deployment guidance. The result is a report of settings to adjust, the value recommended for each, and questions that need your own answer. The check comes with the Claude API skill bundled in Claude Code and is invoked like this:

```text
/claude-api managed-agents-secure
```